**`chunk_by_sentence` (Python)**

`chunk_by_sentence` is the sentence-based chunking function for RAG (Retrieval Augmented Generation) in the Claude Academy course "Claude with Amazon Bedrock". It splits text with `re.split(r"(?<=[.!?])\s+", text)`, joins up to `max_sentences_per_chunk` sentences (default 5) into each chunk with `" ".join(...)`, and advances `start_idx` by `max_sentences_per_chunk - overlap_sentences`, where `overlap_sentences` defaults to 1.

```python
import re

def chunk_by_sentence(text, max_sentences_per_chunk=5, overlap_sentences=1):
    sentences = re.split(r"(?<=[.!?])\s+", text)
    chunks = []
    start_idx = 0

    while start_idx < len(sentences):
        end_idx = min(start_idx + max_sentences_per_chunk, len(sentences))
        current_chunk = sentences[start_idx:end_idx]
        chunks.append(" ".join(current_chunk))

        start_idx += max_sentences_per_chunk - overlap_sentences

        if start_idx < 0:
            start_idx = 0

    return chunks
```